A corporate trainer likes to split a workshop into small groups and wants people in those groups to be able to ask for help. The contractor building her Linux app checks whether Zoom's toolkit has classes for that. The Zoom Video SDK for Linux supports subsessions, and the Zoom plugin's API reference lists six classes for them in two places.

Among the helpers are `IZoomVideoSDKSubSessionHelper`, the subsession helper, and `IZoomVideoSDKSubSessionManager`, the subsession manager. A separate subsessions category holds four more. `ISubSessionKit` is the subsession kit, `ISubSessionUser` is the subsession user, and `IZoomVideoSDKSubSessionParticipant` is the subsession participant. `ISubSessionUserHelpRequestHandler` is the help request handler, which is the class that matches the trainer's wish for groups to call for assistance. The contractor has to read both lists to see the full set.